**A charge that arrives just after the cutoff**

A marketing agency removed a video script generator from its Claude organization while a long script was being written. Later it asked the tool's developer why it was charged for that script.

The generator uses Linked billing in Claude Platform OAuth (beta), where a connected customer pays for requests. Unlinking ends the connection, but it treats new work and work in progress differently. New requests that bill the customer typically stop within about 10 seconds. The timing is the same whether the customer or the app's owner did the unlinking. Requests already running aren't interrupted: they complete, and the customer is billed for them.

The agency's script had started before the unlink, so the charge is expected. The developer can explain the roughly 10-second delay as well, so customers don't expect an instant cutoff.